**When waiting won't restart Claude after API server errors**

Once Claude Tag has used up its automatic retries after repeated API server errors, the work in Slack resumes only when someone mentions Claude in the same thread. A session that isn't a thread session needs the mention as well. The end of Claude's error message shows which case applies: in place of a promise to retry, it says Claude "stopped after retrying" and asks to be mentioned in order to continue.